Lena builds course material for a science tutoring company. She keeps four separate bulk jobs for Claude: plain questions, photo descriptions, questions with standing instructions, and follow-ups in a conversation. She assumed that each kind needed its own job.

One submission to the Message Batches API can hold all four. In the Claude Cookbook's tutorial of October 8, 2024, a simple question, an image analysis, a request with a system prompt and a multi-turn conversation went into the same batch, and each came back as `succeeded`. Every entry has its own `custom_id` and `params`, so the shapes can differ. The Python example below, which uses the SDK's beta namespace, combines two of the kinds; an image request is added the same way, with a base64 image block in its message content.

```python
import anthropic

client = anthropic.Anthropic()
response = client.beta.messages.batches.create(requests=[
    {"custom_id": "system-prompt", "params": {
        "model": "claude-sonnet-5-5", "max_tokens": 1024,
        "system": "You are a helpful science teacher.",
        "messages": [{"role": "user", "content": "Explain gravity to a 5-year-old."}]}},
    {"custom_id": "multi-turn", "params": {
        "model": "claude-sonnet-5-5", "max_tokens": 1024,
        "messages": [
            {"role": "user", "content": "What is DNA?"},
            {"role": "assistant", "content": "DNA is like a blueprint for living things..."},
            {"role": "user", "content": "How is DNA copied?"}]}},
])
```